A plant nursery's chatbot, built on Claude, misses the right care sheet when a shopper types "my fern is going brown" and the sheet says "leaf scorch from dry air." The developer has been padding a hand-written synonym list and wonders what would match meaning instead of words.

Text embeddings do this: they are numerical representations of text that let software measure semantic similarity. Anthropic has no embedding model of its own, and one provider to assess is Voyage AI by MongoDB. Its embedding models, much like generative models, use neural networks to capture semantic context and compress it. Voyage AI's researchers optimize each component of the embedding process, among them the model architecture, data collection, loss functions and optimizer selection.

The developer can embed the care sheets and each question with `voyage-4`, then pass the closest sheet to Claude. Comparing several embeddings vendors first is advisable.